**Q: How do I reach the formatting buttons in Claude Docs without a mouse? I use a screen reader.**

Select some text and press Cmd+F6 (Ctrl+F6 on Windows), which moves focus to the formatting toolbar. Pressing Tab from the text never reaches it. Once you're there:

- The Left arrow and Right arrow keys move between buttons.
- Return or Space uses a button.
- The Down arrow key opens a button's drop-down, such as text style or list type.
- Escape or Tab returns you to the text with your selection kept.

You can also skip the toolbar. The usual shortcuts work in the text, such as Cmd+B (Ctrl+B on Windows) for bold, and a screen reader announces the result.